**Q: Before I forecast anything, how much history should I pull, and what do I do with it? I'm following the DCF guidance in Anthropic's initiating-coverage skill.**

Collect 3-5 years of historical financials. That is the opening move of the first discounted cash flow (DCF) step in the skill's valuation reference, found in the equity-research plugin of Anthropic's financial-services repository. From those statements, calculate historical free cash flow (FCF):

```
FCF = EBIT(1-Tax Rate) + D&A - CapEx - Change in NWC
```

EBIT is earnings before interest and taxes, D&A is depreciation and amortization, CapEx is capital expenditures and NWC is net working capital. The same step asks you to analyze historical growth rates and margins and to identify trends and cyclicality.